**`@tool` plus `create_sdk_mcp_server` (Claude Agent SDK, Python)**

`@tool` and `create_sdk_mcp_server` together are the Claude Agent SDK's equivalent of `@function_tool` in the OpenAI Agents SDK. The decorator defines the tool, and the function bundles tools into the server that is passed to the agent. Porting a tool leaves the logic inside the function alone and replaces only the wrapper.

```python
import json
from claude_agent_sdk import create_sdk_mcp_server, tool

@tool(
    "check_policy",
    "Look up the expense policy for a category. Returns the approval limit. Valid categories: meals, travel, software, other.",
    {"category": str, "amount": float},
)
async def check_policy_claude(args):
    limits = {"meals": 75.0, "travel": 500.0, "software": 200.0, "other": 50.0}
    category, amount = args["category"], args["amount"]
    result = {
        "category": category,
        "limit": limits.get(category.lower(), 50.0),
        "requires_receipt": amount > 25.0,
    }
    return {"content": [{"type": "text", "text": json.dumps(result)}]}

policy_server = create_sdk_mcp_server(name="expense", tools=[check_policy_claude])
```